**Storing tokens between requests on an MCP server**

No cached entry should outlive the access token it relates to, and stored tokens should not be kept unencrypted. Both points apply to any Model Context Protocol (MCP) server that keeps tokens, or the results returned by its authorization server's introspection endpoint. If the server caches either one, encrypt the tokens and remove each entry by its token's expiry.